**Limiting where a Claude Code session can move**

A Claude Code session can relocate its primary working directory through `/cd <path>`, taking on the destination's project settings, including its permission rules and hooks. If you want to narrow the destinations that command accepts, or shut those targets off, the permission system has a rule type for it. These are the `Cd` permission rules.